**Does Claude Duet only respond when I message it, or does it do anything on its own?**

Claude Duet takes the initiative every day. Each morning it gives you a brief: it looks across your email and calendar, picks out what most needs your attention, and can begin the first steps, for example drafting replies for you to review. As the day goes on, it sends updates on the work it's doing and follows up on threads that have gone quiet. It is designed to ask before sending a message. It checks your accounts at set intervals during the research preview, so something urgent can arrive between checks. The preview is open by invitation on Pro, Max, and Ultra plans in the US, India, Indonesia, Brazil, and Japan.